**Newbie question: do I need to have a Claude model deployed before an Azure subscription will link? Mine is brand new and empty, and Anthropic's Verification Portal verified it but says "No Claude usage found in Microsoft Foundry for this subscription".**

With that message and no Claude model deployed in the subscription, yes: deploy one, and then link again. Check first that this is really the subscription where you use Claude. If a Claude model is already deployed there and you still see the message, contact your account team.

One exception overrides all of this. If your own customers use Claude through your product, don't link again, and go to your account team instead. In every case, leave the Azure access setup unchanged, since it was verified.